The `Authorization` header authenticates the example curl request for Update RBAC Group, the beta Claude API endpoint with which Claude Enterprise organizations rename RBAC Groups. Its value is the word `Bearer` followed by the key stored in `$ANTHROPIC_API_KEY`. The same request declares its body as JSON through the `Content-Type` header.

```bash
-H 'Content-Type: application/json' \
-H "Authorization: Bearer $ANTHROPIC_API_KEY"
```